**`ttl: "1h"` with an explicit system marker and automatic caching**

The `ttl: "1h"` setting has to appear in two places when a Claude API request combines an explicit system-prefix marker with 1-hour automatic caching (where available): on the marker and on the top-level `cache_control` field. Both default to 5 minutes. A 1-hour automatic entry after a 5-minute marker breaks the rule that longer TTLs come first. A 1-hour marker followed by a 5-minute automatic tail is allowed.

```json
{
  "cache_control": {"type": "ephemeral", "ttl": "1h"},
  "system": [
    {"type": "text", "text": "<static prefix>", "cache_control": {"type": "ephemeral", "ttl": "1h"}}
  ]
}
```